A bakery chain's production planner runs demand forecasts that take five minutes. Its developer has started sketching a keep-alive loop, assuming that something must stay connected to Claude while a forecast runs.

Async tools on the Claude Messages API make that loop unnecessary. The application answers the slow forecast call at once with a `tool_result` block whose `status` is `"running"`. When `claude-opus-5-6` has nothing else to do or say, it calls the wait tool, which the application declares in `tools`:

```json
{ "type": "wait_20261101", "name": "wait", "max_wait_seconds": 600 }
```

The application can then hold that `wait` call, which simply means leaving it unanswered for a while. Claude's response has already returned, so no request or connection is open during the hold. The planner's own code does the waiting and sends the next request when the forecast is ready. Async tools need no beta header of their own.